**Q: When I create an agent in Claude Managed Agents, is that the thing that runs my task? I keep mixing up "agent" and "session".**

The session is the part that runs. In the Claude Managed Agents beta, an agent is a definition: the model, system prompt, tools, MCP servers, and skills. This Python SDK call creates one:

```python
from anthropic import Anthropic

client = Anthropic()

agent = client.beta.agents.create(
    name="Coding Assistant",
    model="claude-opus-5-6",
    system="You are a helpful coding assistant. Write clean, well-documented code.",
    tools=[
        {
            "type": "agent_toolset_20260401",
            "configs": [
                {"name": "web_search", "enabled": False},
                {"name": "web_fetch", "enabled": False},
            ],
        },
    ],
)
```

A session is a running instance of an agent within an environment, the configuration for where sessions run. It carries out a specific task and generates outputs. To get work done, you start a session after creating the agent.